A game studio's internal coding assistant lets developers run on any of five models: Claude Opus 5.6, Opus 5.5, Opus 5, Fable 5 or Mythos 5. Each run consults a second model for a plan, and the maintainer has started writing five separate allowlists for that second slot.

One list is enough. With the advisor tool (beta on the Claude API), the model doing the work is the executor and the consulted model is the advisor. Opus 5.6, meant for long-running agentic coding and knowledge work, shares its accepted advisors with those four other executors. The nine, as a Python set for the studio's own validation:

```python
VALID_ADVISORS = {
    "claude-mythos-5-2", "claude-fable-5-2",
    "claude-mythos-5-1", "claude-fable-5-1",
    "claude-mythos-5", "claude-fable-5",
    "claude-opus-5-6", "claude-opus-5-5", "claude-opus-5",
}
```

The chosen ID goes in the `model` field of the `advisor_20260301` tool definition.